A nonprofit on a Claude Team or Enterprise plan can get to a one-page AI use policy by settling six questions, each answered in a few lines. Why do we use AI? Which work is encouraged, which is ask-first, and which is off-limits? How does Claude handle our data? Does a person check the output? Which tools do staff use? Who is the policy owner, who is the account's Primary Owner, who signs, and when is the policy reviewed? The Claude admin and the policy's signer answer these together. This is the "six decisions" step in Claude Academy's nonprofit tutorial on data handling and AI use policy.